An archivist at a regional newspaper wants a tool that reads decades of council meeting transcripts in one pass and drafts a long chronology of a zoning dispute. Her prototype chops the transcripts into slices and glues partial timelines together, and her team runs on Microsoft Foundry.

Claude Opus 4.8 (`claude-opus-4-8`) fit this job when Anthropic launched it on May 28, 2026, as its most capable model at that date. It supported a 1M token context window, the amount of text the model can work with at once, by default on four platforms: the Claude API, Amazon Bedrock, Google Cloud, and Microsoft Foundry. Its 128k max output tokens left room for a lengthy chronology. It also had the same set of tools and platform features as Claude Opus 4.7. She selects it by setting the model ID to `claude-opus-4-8`.